**The Python floor and CI matrix for `anthropic` 1.x**

The Python floor, meaning the oldest interpreter a project declares support for, must be 3.10 or later for the `anthropic` Python SDK 1.x. Raising it, together with the CI matrix of versions that tests run on, is a project-level decision and not one of the mechanical code edits. During a Claude API upgrade it is best proposed as a separate change that the project's owner can approve on its own.